**Port 8080 is often taken on my users' laptops, so my desktop app falls back to others. Must I register a redirect URI for every candidate port to support Claude sign-in?**

One registration covers them all. Signing in with Claude, currently a beta feature, lets a desktop or CLI app register a local redirect URI with an asterisk where the port number would go. That entry accepts any port. The request itself then names the port that the app is really listening on:

```text
Registered:    http://localhost:*/callback
redirect_uri:  http://localhost:8081/callback
```

If the next launch lands on port 8082, `redirect_uri` carries 8082 and the registration stays unchanged. Both client types can work this way, and the allowed local hosts are `localhost`, `127.0.0.1`, and `[::1]`.